**I sit in a lot of calls and lose track of which one a decision came from. Am I right that Tactiq lets me ask Claude about all my past meetings, and not just the latest one?**

Yes, that matches how the plugin is described. Tactiq's listing in the Claude marketplace presents meetings as context for Claude and sums up the scope as "Your entire meeting history, answerable." It gives three kinds of question a user can put to Claude: what was decided, who they spoke with, and what has come up across any call. Your case, tracking down a decision from past calls, fits the first of these. The listing names Google Meet, Zoom and Microsoft Teams as the covered platforms.